**Approval policies in Claude Ship: where Claude decides and where people do**

Claude Approvals is the beta agent in Anthropic's Claude Ship that makes the approval decision on a pull request. Its rules come from the team, in the form of a policy file kept in the repository. Anthropic describes the arrangement as working like a smarter CODEOWNERS file.

A policy can lead to two kinds of outcome. Routine changes may be approved by Claude alone, provided the policy allows that. Certain scenarios can instead be made to need deeper human sign-off. In reaching a decision, Claude Approvals can draw on a variety of signals, among them the findings of Code Review, the reviewing component of Claude Ship, and the team's own natural-language classifiers.

Anthropic advises most customers to adopt it in two stages. The first is observe-only mode, used to build confidence. The second is configuring branch protection so that Claude Approvals' green light is required.

An episode that Anthropic recounted in its November 23, 2026 announcement shows a person and the agents working on one change. Analytics API documentation had implied that an Admin key could pull Pro and Team usage, which confused a customer. Asked by a product manager whether a fix was in flight, Claude Tag opened one. Code Review raised nothing blocking, a docs reviewer gave sign-off, Claude Approvals passed, and the merge happened that evening.

The Claude Code team, which uses Claude Ship on many of its pull requests, said this widens who can act on customer feedback. A product manager can work through ideas with Claude Tag, have it open the pull request, and leave review, fixes, and the approval decision to Claude Ship.